**Read-only attributes that became objects in Anthropic Terraform provider 0.2.0**

Anthropic Terraform provider 0.2.0 turned three read-only resource attributes from strings into objects: `paused_reason.error.error` on `anthropic_beta_deployment`, `state.disabled.reason` on `anthropic_beta_telemetry_destination`, and `attachment` on `anthropic_external_key`. Because they are read-only, only expressions that read them change. Data source attributes changed as well, among them `source` on the RBAC role data sources (`anthropic_rbac_role`, `anthropic_rbac_roles`, `anthropic_beta_rbac_role`, `anthropic_beta_rbac_roles`) and `limits.source` on `anthropic_workspace_rate_limits`.